The App integrations page of the Claude Console (`platform.claude.com/keys/app-integrations`) is where you register an app for App Attest with Claude for Foundation Models, a beta Swift package. Click **Create app integration**, then provide a name, the workspace to bill, your Apple Developer Team ID and between one and 32 bundle IDs. After creation, the integration's **Overview** tab shows a client ID beginning with `clid_`. Copy it into your app:

```swift
ClaudeLanguageModel(
  name: .sonnet5,
  auth: .appAttest(clientID: "clid_...")
)
```